# One instruction block: what Claude receives from scattered system messages

OpenAI's chat format lets instructions appear at any point in a conversation under two roles, `system` and `developer`. Anthropic's OpenAI SDK compatibility layer, which lets OpenAI client code test the Claude API through Chat Completions, translates most inputs directly into Claude API parameters. These two roles are a distinct exception. The layer collects every message of either role, joins them with a single newline (`\n`), and supplies the string as the top-level `system` field, ahead of all messages. This move is called hoisting.

Consider this Python list sent to `claude-opus-5-6`:

```python
messages = [
    {"role": "system", "content": "You plan hiking routes."},
    {"role": "user", "content": "Suggest a day walk."},
    {"role": "assistant", "content": "Try the ridge loop."},
    {"role": "developer", "content": "Give distances in miles."},
    {"role": "user", "content": "How long is it?"},
]
```

The resulting `system` value is `"You plan hiking routes.\nGive distances in miles."`, and the instruction about miles no longer sits after the first exchange. The two roles are treated alike: `content` is fully supported but relocated to the start, and `name` is ignored.

The `assistant` turn passes through because string content and `text` parts are fully supported. Had it carried a `refusal` field, an `audio` field or a content part of type `refusal`, the layer would have ignored those pieces.

Wording matters as well as position. A prompt that went through extensive adjustment is likely tuned to OpenAI specifically, so consider reworking it for Claude with Anthropic's Prompting best practices guide. Instructions that must arrive partway through a conversation can use mid-conversation system messages in the native Claude API.